A municipal library system has an agent that places holds through the catalog's MCP (Model Context Protocol) server. One branch group's worker is written in Python and another's in Go. When the catalog stopped answering one afternoon, both agents stalled for over five minutes, and the developer suspected a shared network fault.

The matching delay comes from Claude Managed Agents itself, which is in beta. On a self-hosted worker, the process that runs a session's tool calls on your own machines, a call to a wrapped MCP server can hang. If the MCP client has no timeout, the Python SDK and the Go SDK rely on the same backstop: the worker's tool call limit. It fires after 325 seconds, and only then does the call become an error tool result. To get the error sooner in either language, give the MCP client its own timeout.